# Integration Test Plan for a Claude Tag Domain Client

**Scope.** This plan covers a client that creates and edits domain entries, the allow and block rules that a Claude Tag Bundle applies to requests.

**Preconditions.** The test organization must be a Claude Enterprise organization, since no other kind can call the Claude Tag API. The API is in beta, with the header value `experimental-claude-tag-2026-10-21`. Every call carries an Enterprise Admin API key and the Claude Tag API headers. The base URL is `https://api.anthropic.com/v1/organizations/claude_tag/bundles/{bundle_id}`.

**Test 1: create.** Send this body to `POST /domains`:

```json
{"match": {"hosts": ["status.example.com"]}, "action": {"type": "allow"}}
```

The response is the new entry. Assert the following:

* `id` begins with `apr_`.
* `type` equals `bundle_domain`.
* `bundle_id` equals the Bundle in the URL.
* `read_only` is a boolean, which is `true` for a read-only entry.
* `created_at` and `updated_at` parse as RFC 3339 timestamps.

A Java client reads the type through `_type()`. Java and PHP spell the timestamps `createdAt` and `updatedAt`, while C# and Go use `CreatedAt` and `UpdatedAt`.

**Test 2: update verb.** Confirm that the client's update call issues `POST /domains/{domain_id}`. Creating and updating share the `POST` method and differ in the path. The update also returns the entry, so the assertions from Test 1 can be reused.

**Test 3: rejected hosts.** None of these values should be accepted in `hosts`:

| Value | Problem |
| --- | --- |
| `https://example.com` | Has a scheme |
| `example.com:8443` | Has a port |
| `example.com/api` | Has a path |
| `localhost` | Has no dot |
| `*.com` | Wildcard over a top-level domain |

**Test 4: accepted hosts.** Create allow entries with `example.com`, `*.example.com` and `*`, one host per entry. These are the three valid host forms.